Moving an agent from a Claude 4.5 model to a newer one changes how thinking works in Claude's Managed Agents. The fixed, unchangeable token budget that the service applied on Claude 4.5 is no longer the mechanism, and the developer still has no `budget_tokens` value to supply, since that parameter of extended thinking is limited to the Messages API. For every model past the 4.5 generation, the mode Managed Agents chooses is adaptive thinking, and the effort setting on the agent's model is the lever to adjust.